**Q: I see "Allow tasks" in the app, but I can't find a config key with that wording. What's it called? And what about Chat and Code?**

"Allow tasks" is the app's name for the key `coworkTabEnabled`, which is why searching for the displayed wording misses it. In Claude Desktop on 3P (third-party), the related managed-configuration keys are `chatTabEnabled` for "Allow Chat", `isClaudeCodeForDesktopEnabled` for "Allow Code" and `desktopHome` for "Desktop home".

All four belong to the Capabilities category, and all four also work with the Admin Console. Outside of that, a key can be set in an MDM profile or the local configuration file, or returned from a bootstrap server, unless its entry has a label saying otherwise.